**`verifiedPeerPid` (TypeScript Agent SDK, Claude Code v2.1.216 or later)**

`verifiedPeerPid` is an optional number in a `peer` origin: the ID of the process that connected to this session's cross-session messaging socket. The kernel verifies it, and Claude Code reads it from the connection, not the payload. It is absent when Claude Code can't verify the process, such as on Windows or for a message that didn't come through the socket. Treat a cross-session message without it as unverified. The value is provenance, not an authentication token: a forwarded message shows the forwarding process rather than the author, and process IDs can be reused.

```typescript
{ kind: "peer"; from: string; verifiedPeerPid?: number } // excerpt
```